**Document text is not confined to `attachment` blocks**

`attachment` is one of three content block types that can carry a document's text in an Inference hooks transcript; `text` and `tool_result` are the other two. An AI security server, the HTTPS service that gives allow or deny verdicts for a Claude Enterprise organization, should check each of them. The field differs by block: `text` on `attachment` and `text` blocks, and `content` on `tool_result` blocks. An attachment's `text` can be `null`.